Staff at a consulting firm use Claude in spreadsheets, code editors and the browser, and the developer of an eDiscovery (electronic discovery) connector must work out which of those conversations one export covers. The Compliance API's local sessions are the ones that run on users' machines while they are signed in with their Claude Enterprise account. They come from:

- Cowork in Claude Desktop
- Claude Code in the terminal, Claude Desktop, or an IDE extension
- The Claude Science desktop app
- Claude for Microsoft 365 in Excel, PowerPoint, Word, and Outlook
- The Claude add-ins for Google Docs, Google Sheets, and Google Slides
- The Claude in Chrome extension's classic side panel and scheduled shortcuts

The connector lists them with `GET /v1/compliance/apps/sessions/local`. Coverage is stable for Cowork, Claude Code and Claude for Microsoft 365, and in beta for the rest. With HIPAA readiness enabled, only Cowork and Claude Code sessions are returned.